`system_prompt` (TypeScript: `systemPrompt`) and the `CLAUDE.md` hierarchy are two Claude Agent SDK sources of instructions, and both map to one field in Claude Managed Agents (beta): a single `system` string on the agent. The field's spelling varies by SDK language. C# and Go call it `System`, and Ruby calls it `system_`. In Python it is set when the agent is created:

```python
agent = client.beta.agents.create(
    name="weather-agent",
    model="claude-opus-5-6",
    system="You are a concise weather assistant.",
    tools=[{"type": "agent_toolset_20260401"}],
)
```